Sampling parameters is the common label for `temperature`, `top_p`, and `top_k`. Anthropic's guidance for Claude Haiku 5.5 is to omit all three, so a request that names `claude-haiku-5-5` as its model should carry none of them. The advice covers the whole set, and dropping `temperature` while still sending `top_p` or `top_k` does not follow it. A different setting, the `effort` parameter, is supported on Claude Haiku 5.5 and controls how deeply the model thinks.